The second of the two commands that Claude Platform's Verification Portal provides for a Microsoft Azure subscription has to be rerun by a subscription owner in one failure case. If linking shows “Couldn’t verify access”, none of the portal's listed causes applies, and Anthropic's app received the Reader role by some other route (the Azure portal, for example), remove that role assignment first. After it is deleted, the owner runs that second command again.